**My orchestrator launches a fresh container per Managed Agents session (self-hosted). Will the container find the work secret by itself, like my old worker did?**

It won't. An in-process worker picks up the work-item `secret`, the per-session credential Anthropic issues on a claimed item, straight from the work item. In the sandbox-per-session pattern, delivery is your job, and there are two ways to do it:

1. Forward the value into that session's sandbox as `ANTHROPIC_WORK_SECRET`. The `EnvironmentWorker` method for one already-claimed item (`.handle_item()` in Python, `.handleItem()` in TypeScript, `.HandleItem()` in Go) falls back to that variable.
2. Pass it explicitly as `work_secret=` (Python), `workSecret` (TypeScript) or `WorkSecret` (Go).

Whichever you choose, only the sandbox serving that session should receive it. Never bake it into an image, write it to a shared volume or log it.